**My callback handler for connector sign-up with Claude goes straight to the account lookup. What belongs ahead of it?**

Four checks and calls come first when the person returns from Claude's approval page:

1. Use your own `state`, the random value you sent in your sign-in request, to find Claude's saved request.
2. Check the callback's `iss`.
3. Exchange the code.
4. Validate the ID token.

Only then search for an account. If the returned `state` matches neither a saved request nor a flow that your product started, or `iss` is missing or wrong, redirect to an error page on your own site instead of Claude's `redirect_uri`. Signing in with Claude is a Beta Service, so endpoints and parameters can change.